Blank Metal's lead processor, a plugin built in Claude Cowork, handles a full day's volume of sales leads in a couple of hours, according to Chief Revenue Officer Elli Rader. She told Anthropic that the firm receives anywhere from 3 to 10 leads daily and that the manual version of the work meant days of research, scoring and data entry. By her estimate the plugin saves at least a couple of hours a day processing leads across four people.